**Code review: an action that updates UI state in the email-agent demo**

This review covers a TypeScript action for the email-agent demo in anthropics/claude-agent-sdk-demos. In the demo's UI State and Components System, an action is code that updates stored UI state and can return a component to render.

```typescript
// agent/custom_scripts/actions/update-my-state.ts
import type { ActionTemplate, ActionContext, ActionResult } from '../types';
import type { MyState } from '../ui-states/my-state';

export const config: ActionTemplate = {
  id: 'update_my_state',
  name: 'Update My State',
  description: 'Update the state and show component',
  icon: '📝',
  parameterSchema: {
    type: 'object',
    properties: {
      name: { type: 'string', description: 'Item name' }
    },
    required: ['name']
  }
};

export async function handler(
  params: { name: string },
  context: ActionContext
): Promise<ActionResult> {
  const stateId = 'my_state';
  let state = await context.uiState.get<MyState>(stateId);
  if (!state) {
    state = { items: [], count: 0 };
  }
  state.items.push({ id: `item_${Date.now()}`, name: params.name });
  state.count++;
  await context.uiState.set(stateId, state);
  return {
    success: true,
    message: `Added "${params.name}"`,
    components: [{
      instanceId: `comp_${Date.now()}`,
      componentId: 'my_component',
      stateId
    }]
  };
}
```

**Location and exports.** The file is in `agent/custom_scripts/actions/`, where actions belong. It exports `config` with all five fields (`id`, `name`, `description`, `icon`, `parameterSchema`) and an async `handler` that takes `params` and an `ActionContext` and resolves to an `ActionResult`. All three types come from `'../types'`.

**Parameters.** The schema declares a required string `name`, which agrees with the handler's `params` type.

**State handling.** The order is correct: read with `context.uiState.get`, substitute a default when nothing comes back, modify, then save with `context.uiState.set`. Both calls are awaited.

**Return value.** The `components` array names what to render. Here `'my_component'` is the component's key in `componentRegistry`, and `stateId` equals the UI state template's `id`, `'my_state'`. Approved.